Anthropic Human Review has to be off for Enterprise Frontier Safeguards (EFS, in beta). Turning it off has two requirements: Anthropic has approved it for your organization, and your organization's policy doesn't require Anthropic Human Review. A workspace save with customer-owned Amazon S3 storage can fail with an error saying that EFS needs Anthropic Human Review off, or that Anthropic doesn't offer Human Review of data in your own storage. In both cases the save changed nothing.